**Granting people and service accounts permission to connect**

Before a user or a service account can reach Claude Models on Google Cloud (Anthropic managed) from Claude Desktop on 3P (third-party inference), that identity needs a role on the Google Cloud project set up for the service. One grant covers all the workspaces that the project contains, not just a single one. The role to assign for each connecting identity is `roles/claude.user`.